**Q: Am I right that scan-plugins always reports unpinned MCP launchers, but only fails on them if I opt in?**

Yes. In the scan-plugins action from anthropics/claude-plugins-community, detection of floating servers (MCP servers started by `npx`, `bunx`, `uvx` or `pipx` with an unpinned package spec) is always on. Each floating server gets a `::warning`, the summary has an `Unpinned auto-exec` column, and the `scanned` and `pin-scanned` outputs carry `unpinned_autoexec_runtime` and `unpinned_autoexec_specs` fields. Severity is left to each consumer of the action. By default the check only annotates. Setting `fail-on-unpinned-autoexec` to true makes any floating launcher that has not been waived fail the job:

```yaml
        with:
          fail-on-unpinned-autoexec: true
```